Content properties in Confluence Cloud are arbitrary JSON attached to pages, blog posts, comments, attachments and spaces. The confluence-api skill in Anthropic's claude-tag-plugins repository shows the page endpoints: one path lists and creates properties, taking a `key` and a `value` of any JSON on `POST`, and a second path addresses a single property by its ID. A `PUT` to that single property requires `version.number`.

```
GET/POST /api/v2/pages/{id}/properties
{"key","value":<any JSON>}

GET/PUT/DELETE /api/v2/pages/{id}/properties/{propId}
```